# How to import memory into Claude on the legacy memory experience

Claude's built-in import flow brings memory over from another AI provider. These steps apply to the legacy memory experience. You have it if you see Memory in Settings > Capabilities, or a "Generate memory from chat history" setting in the updated Settings layout. Imports work on the web and in Claude Desktop. Enterprise plans on the legacy memory experience can't currently import memory.

**Step 1: Export from your current AI service.** Send that service a prompt asking it to list everything it has stored about you, then copy its reply. Anthropic recommends a prompt written for this job, and Claude shows it inside the import flow.

**Step 2: Open the import flow in Claude.** Either entry point works:

- Go to Settings > Your Claude (Settings > Capabilities in the older Settings layout), find the Memory section, and select "Import."
- On the home screen, click "Get started" on the "Import memory to Claude" card.

The flow displays the recommended export prompt together with a text box for the results.

**Step 3: Paste and import.** Put the text from your previous provider into the text box and click "Add to memory." Claude extracts the key information and saves it as individual memory edits. Click "Manage edits" to review them.

Memory imports are experimental and still in active development, so Claude may not always incorporate imported memories successfully.